# Decision guide: picking a `permissionMode` value for a Claude Code subagent

The `permissionMode` frontmatter field of a Claude Code custom subagent accepts six config values plus one alias. Start by asking whether you need the field at all. Left unset, the subagent simply inherits the main conversation's permission mode. When you do set it, the main conversation's mode still decides whether Claude Code uses your value.

**You want to be asked before the subagent acts.** Choose `default`, which is Manual mode and prompts for permission. Writing `manual` means the same thing.

**You want edits to go through without prompts.** Choose `acceptEdits`. It auto-accepts file edits and common filesystem commands, provided the paths lie in the working directory or in `additionalDirectories`.

**You want automated review.** Choose `auto`, in which a background classifier reviews commands and writes to protected directories. If the main conversation itself is in auto mode, the subagent runs in auto mode regardless of its setting, and the classifier judges its tool calls against the main conversation's block and allow rules. For a subagent that Claude started with the Agent tool, the classifier also checks the finished work and the final report before delivery. Agent team teammates don't get that closing review.

**You want no interruptions and prefer denial to a prompt.** Choose `dontAsk`. Any call that would have shown a permission prompt is denied automatically, although a mod you installed can still approve some of those calls. Most calls you have already allowed continue to run.

**You want plan mode.** Choose `plan`.

**You want permission prompts skipped.** That is what `bypassPermissions` does, but a subagent runs in this mode only when the main conversation does.

```yaml
---
name: code-reviewer
description: Reviews code for quality and best practices
permissionMode: dontAsk
---
```